When a worksheet tells students to use the table below, that table has to be there. Likewise, a reference table must share its numbers with the problems it serves, and an exit ticket that the teacher collects separately must be printed as a separate piece. One page also has to hold the whole of a task: the prompt, the material it works from, the supports and the space for the answer. These demands fall under "Document integrity" in the output contract of `k12-lesson-plan-creation`, a Claude for Teachers skill.